Yusuf wrote a small relay that forwards Claude Code's traffic, and it sometimes garbles or strips the labels on the streamed pieces of a reply. Claude Code fails those responses, and he wants to watch what comes through while he tracks down the bug in his relay.

The failures come from a check in Claude Code that fails a streamed response when a stream event's name is damaged or missing. Setting `CLAUDE_CODE_DISABLE_STREAM_DAMAGE_CHECK` to `1` turns that check off:

```bash
export CLAUDE_CODE_DISABLE_STREAM_DAMAGE_CHECK=1
claude
```

There is a real cost. With the check disabled, a tool call can run on incomplete input, so Yusuf does this only in a scratch directory and removes the variable once the relay is repaired. Exporting it in one shell limits it to that terminal session. The variable requires Claude Code v2.1.337 or later.